**Q: We've automated Claude access through SSO, so I figure seats take care of themselves as we hire. Right? Also, can people land in the correct role from day one?**

Seats still need attention. Whether you use just-in-time (JIT) provisioning, which creates accounts at first login, or SCIM directory sync (Enterprise plan only), new users can be provisioned only if seats are available. Ensuring that is the job of an Owner or Primary Owner. Anthropic recommends monitoring seat usage and adding seats ahead of need so your team's access isn't interrupted.

For your second question, enable group mappings. They work with both JIT and SCIM and provision users directly into a specific role and seat tier.